**Claude Code v2.1.290 and "Reconnect extension"**

Claude Code v2.1.290 marks a change in how the "Reconnect extension" option of the `/chrome` command behaves. Before that version, selecting the option didn't restart a failed connection to the Claude in Chrome extension. Someone on an earlier version whose browser tools don't return after reconnecting should update Claude Code. Running this in the shell shows the installed version:

```bash
claude --version
```